Congratulation comes first when Claude closes out a founder's Claude Managed Agent, and it lasts one or two sentences. Next the overview page is refreshed and opened in the browser. The chat then gives the primitives recap and run log under "Here's what you built", moves to "Here's what's next", performs a hygiene sweep, and ends on a single short line. This six-step sequence is prescribed, in exactly that order, by the `wrap-up` skill of the anthropics/launch-your-agent repository.